**My understanding is that every report from the TRES feedback skill carries a `"plugin-feedback"` tag, whatever it's about. Is that correct?**

Correct. In the TRES Finance plugin for Claude Code, the `tres-request-skill-update` skill says the `tags` array passed to the `save_ai_conversation_feedback` MCP tool always includes `"plugin-feedback"`. A category tag goes in beside it, chosen from `"bug"`, `"feature"`, `"improvement"`, `"new-skill"`, `"mcp-issue"`, `"praise"` and `"general"`. The skill name is added if applicable. A bug report about the plugin's reconciliation gap skill, `tres-recon-gaps`, would therefore carry these tags:

```
["plugin-feedback", "bug", "tres-recon-gaps"]
```

Feedback that isn't about a particular skill carries just the first two kinds of tag.